`ALLOWED_COMMANDS` and `SHELL_OPERATORS` drive `validate_command`, the example Python check for the Claude API bash tool:

```python
ALLOWED_COMMANDS = {"ls", "cat", "echo", "pwd", "grep", "find", "wc", "head", "tail"}
SHELL_OPERATORS = {"&&", "||", "|", ";", "&", ">", "<", ">>"}
```

After `shlex.split`, the function refuses unparseable or empty input, a first token outside the allowlist, and any later token that is an operator or begins with `$` or a backtick. An operator glued to a word escapes it: in `cat data.txt|grep x`, `data.txt|grep` remains one token. The check is therefore no enforcement boundary.